Whenever Oksana switches on an add-on that she found for her bookkeeping work, Claude's desktop app stops and asks if she wants to go ahead. She worries that the same prompt will now interrupt every new conversation.

The question is tied to specific actions. In the app, Claude Desktop on third-party (3P) asks whether to continue each time a user installs, uploads, or turns on a plugin that the organization didn't provide. The reason is that the plugin may run code on the device.

It doesn't ask when a session starts, when a plugin updates, or about a plugin that is already on. Oksana can therefore leave her plugin on and work without repeated prompts. In Claude Desktop 20.10192.0 or later, the question is also skipped for a plugin that starts nothing on the device by itself.